**Q: I'm curious how Anthropic's legal plugin suggests an in-house team stay current on regulation day to day. Does its compliance-check skill give a routine?**

A: It gives a five-step approach. The compliance-check skill in Anthropic's Legal Productivity Plugin starts with subscribing to regulatory authority communications such as newsletters, RSS feeds and official announcements. Next comes tracking relevant legal publications for analysis of new developments, then reviewing industry association updates for sector-specific guidance. The fourth step is maintaining a regulatory calendar of known upcoming deadlines, effective dates and compliance milestones. The fifth is briefing the legal team on material developments that affect the organization's processing activities.